# Guide to Interpreting a FHIR Bundle Response

The bundle reference in the fhir-developer skill, part of Anthropic's Claude for Healthcare plugin, shows three replies that a FHIR server can give to a Bundle request. The HTTP status and the body together identify which case applies.

**Case 1: HTTP 200 OK with a `transaction-response` Bundle.** The transaction succeeded. Transactions are all-or-nothing, so this result covers every entry. For each resource created, the entry gives the `fullUrl` on the server and a `response` holding `"status": "201 Created"`, a versioned `location` such as `Observation/456/_history/1`, and the weak `etag` W/"1".

**Case 2: HTTP 400 Bad Request with an OperationOutcome.** The transaction failed and was rolled back in full. An OperationOutcome is the resource that describes the error. The reference's example concerns an Observation sent without a status:

```json
{
  "resourceType": "OperationOutcome",
  "issue": [{
    "severity": "error",
    "code": "required",
    "diagnostics": "Observation.status is required",
    "expression": ["Bundle.entry[1].resource"]
  }]
}
```

The `diagnostics` field states the problem and `expression` locates the entry at fault. One faulty entry brought down the whole bundle, which is the behavior intended for related data that must succeed together.

**Case 3: HTTP 200 OK with a `batch-response` Bundle.** The overall status does not settle how individual entries fared, because results can be mixed. The reference's batch example returns 200 OK, 404 Not Found and 201 Created for its three entries. Here the error is nested inside the failed entry, at `response.outcome`, as an OperationOutcome with severity `error` and code `not-found`.

An OperationOutcome thus appears in two different positions: as the entire body of a failed transaction, or within one entry of a batch reply.